**Q: We build a custom schema for each request when using structured outputs on the Claude API, tailored to that user's query. Could that be hurting our response times?**

Very likely. Structured outputs enforce the response shape from your schema, and a schema that is new or changed pays a one-time wait while it compiles. Generating schemas per request means paying that wait again whenever the schema differs. Reuse avoids it, within limits: a compiled schema stays cached only for a while after its last use, so one that sits idle long enough drops out of the cache. Stop generating schemas per request, settle on stable ones, and keep your tool set stable as well.